A hobbyist preparing his first contribution has seen Claude model names written both with and without a string of digits for a date at the end, and he asks which form reviewers will propose. The `model-check` command in the Claude Cookbooks repository, stored in `.claude/commands/model-check.md`, settles it in its fourth check. Claude is told to suggest the non-dated alias and never a dated ID.

```
claude-sonnet-5-5            non-dated alias, the form to suggest
claude-sonnet-4-5-20250929   dated ID, never suggested
```

An alias here is the model name with no date suffix, and a dated ID ends in a date such as `20250929`. When Claude proposes a replacement model name during this review, the proposal takes the first form. The hobbyist can write the alias from the start.